**The response step of PDF support**

The last stage of PDF support in the Claude API is the answer itself. After the document has been converted into page images and extracted text, Claude uses the PDF's contents in its reply when they are relevant to the request. The reply is not limited to one kind of material: it can rest on the written text, on visual content such as charts and diagrams, or on both. This holds for all active Claude models, including `claude-opus-5-6`.